**Q: Mid-rotation on Docker Compose: two tunnel clients are up for our Claude Enterprise MCP tunnel, one on the new connect token. When is it safe to drop the old one?**

Only after the new client has authenticated. With `OLD` and `NEW` holding the two containers, run this in the shell where you set them:

```bash
sleep 5; docker logs "${NEW:?}" 2>&1 | grep "at capacity" ||
  { docker logs "$NEW" 2>&1 | grep "relay authenticated" && docker stop "$OLD" && docker rm "$OLD"; }
```

After waiting 5 seconds, it stops and removes the old client only if the new client's logs contain `relay authenticated` and not `at capacity`. Read the output this way:

- `relay authenticated`: continue.
- Nothing: run the command again.
- Nothing a second time, or `at capacity`: remove the second tunnel client.